**Q: Odd bug. I declined an MCP server's form in Claude Code, yet the server behaved as if I'd accepted. My `ElicitationResult` hook always returns `accept` with cleaned-up values, but it only runs on accepted forms, right?**

That assumption is the bug. Claude Code also runs `ElicitationResult` hooks when the user declines or cancels, and the `action` your hook returns replaces the user's. A hook that always returns `accept` turns a declined request into an accepted one.

Check that the input's `action` is `accept` before returning `accept`, and print nothing otherwise. This Bash guard uses `jq` and stops early for declines and cancels:

```bash
input=$(cat)

if [ "$(jq -r '.action' <<<"$input")" != "accept" ]; then
  exit 0
fi
```

Exiting 0 with no output passes the user's response through unchanged.